**"View and manage memory" for viewing saved memory**

"View and manage memory," located in Settings > Capabilities, shows a user's saved Claude memory when the account has the legacy memory experience and the older Settings layout. Clicking it opens the saved memory, which doesn't include Claude Duet's working notes. An account that lists Memory in Settings > Capabilities is on legacy memory. With the updated Settings layout, legacy users go to Settings > Your Claude and select "Open" or "Manage" next to Claude's memory.